**How Claude Code's auto mode decides what runs**

In manual operation, Claude Code asks the user to approve actions through permission prompts. Auto mode replaces those prompts with a classifier, an automated check through which each tool call is routed. The classifier targets three kinds of action: those that are irreversible, those that are destructive, and those aimed outside the user's environment. Anthropic describes the design as a balance between users' wish not to be interrupted and a system that helps avoid harmful actions.

The classifier is not the first gate. Permission rules that a user has configured still fire before it. One category is treated differently: allow rules broad enough to grant arbitrary code execution, such as `python:*`. Auto mode sets these aside, because honoring them would let commands bypass the classifier entirely. The settings files themselves are not modified, and the set-aside rules apply again the moment the user switches to another mode.

A block does not normally end the task. By Anthropic's August 2026 account, Claude in Claude Code usually finds a safer way forward by itself or asks the user directly for the go-ahead. There is a limit on how long this continues without progress: after three blocks in a row, or twenty across a session, Claude Code falls back to manual approvals.

Each classifier check consumes a small number of extra tokens per tool call. Anthropic calls this classifier overhead, and effective August 7, 2026, it stopped charging Claude Code users on Pro, Max, Ultra, and Team plans for it.